**Q: WAG flow, step by step?**

Under Workload Authorization Grant (WAG), the OAuth-based open standard that Anthropic co-authored, the exchange has three steps. First, the agent's platform, for example Claude Tag or Claude Managed Agents, gives that individual agent its own short-lived credential. Second, the agent presents the credential to the authorization server of the system it wants to use. Third, the authorization server checks that the credential came from a trusted platform and hands back an access token. No shared key is involved at any step, and the resulting access is scoped to the agent's permissions.